**`memory_store_id` path parameter (Update a Memory Store, Claude API beta)**

`memory_store_id` is the string path parameter in `POST /v1/memory_stores/{memory_store_id}`, the Claude API's beta Update a Memory Store endpoint. It identifies which memory store, a workspace-scoped container for agent memories, the request should change. The ID has the form `memstore_...`. One restriction applies to the store it points at: if that store is archived, the request fails with HTTP status 400.